**Emitting a Claude Code plugin hint on every run**

A CLI can print its plugin recommendation each time Claude Code invokes it without repeating the prompt to the user. Whatever the user answers, Claude Code never asks about that plugin a second time. It also caps prompts at one per session and stops altogether on a machine where 100 plugins have been prompted for. These are the frequency limits for the `<claude-code-hint />` tag, which applies to official-marketplace plugins.